Every quarter, Sofia's script walks through a saved list of workspaces and lowers a reporting bot's permissions in each. This time one request comes back with HTTP 400 while the others succeed. The failing entry is a workspace from a finished client project, archived last month.

This is expected behavior of the Claude API's Update Service Account Workspace Member endpoint, which changes a service account's role in a workspace. When the `workspace_id` in `POST /v1/organizations/workspaces/{workspace_id}/service_accounts/{service_account_id}` refers to an archived workspace, the endpoint returns 400.

Sofia removes archived workspaces from the list before the loop runs, so the script sends role changes only for workspaces that are not archived. She also skips archived service accounts, because the endpoint rejects updates to those as well.